On Claude Platform on AWS, Anthropic relies on AWS infrastructure to process API requests, run model inference and store workspace content such as prompts, outputs, files, Skills and batches. One exception depends on a date: for workspaces created before September 18, 2026, 00:00 UTC, Anthropic might process requests, store data and run inference outside AWS. Whichever side of that date a workspace falls on, subservices might change without notice. Setting the `inference_geo` parameter on each request pins inference to a specific geography.